# Briefing for Supervising Professors: What the Communication Log Does

**Subject:** the per-case client communication logs kept in `client-comms/` by Claude for Law School Clinics, the `legal-clinic` plugin in Anthropic's `anthropics/claude-for-legal` repository.

**Why the log is kept.** The folder's README names four purposes. Two concern the record itself. Malpractice defense depends on documentation, because a statement such as "we communicated X on date Y" needs a record. Client file retention is the other: law school clinics have retention obligations, and the log is part of the complete file.

The remaining two purposes concern how the clinic runs. Clinic students turn over every semester, and the README lists continuity at handoff as a reason for the log: an incoming student can read it and know the client's story without re-interviewing. It also lists pattern visibility, with the example that five voicemails unreturned over six weeks is a supervision flag.

**What kind of document it is.** The README classifies the log as a factual record of contact rather than legal work product. Students record the substance of each contact there and keep their strategy and analysis in other places.

**How errors are fixed.** The log is append-only, meaning that entries are added and past entries are never edited. When an entry was wrong or needs clarification, the student writes a new entry that references the old one. The README's reasoning is that the record of what was said and when is part of the client file, and that "rewriting history defeats the purpose."